Suppose a beta response from the Claude API holds a thinking block and two `tool_use` blocks, each requesting a tool. A manual loop in the Anthropic Java SDK puts that response into the conversation exactly as received, with the thinking block kept. Next it adds a single user message carrying two `tool_result` blocks, one per request, and calls the API again. The builder methods for these steps are `addMessage` and `addUserMessageOfContentBlockParams`.

```java
// firstResult and secondResult are BetaContentBlockParam tool results
List<BetaContentBlockParam> toolResults = List.of(firstResult, secondResult);

createParamsBuilder.addMessage(response);
createParamsBuilder.addUserMessageOfContentBlockParams(toolResults);

response = client.beta().messages().create(createParamsBuilder.build());
```